**Q: I assumed I have to make the tunnel in the Claude Console before every Helm install of MCP tunnels. Is there a way to skip that click-through?**

Yes, if you use programmatic access, meaning the chart authenticates to the Tunnels API through Workload Identity Federation. In the Anthropic Helm chart for MCP tunnels (research preview on Claude Platform), the `tunnel.id` key in `values.yaml` decides the behavior. Left empty, it makes the chart's setup hook create a tunnel while installing:

```yaml
tunnel:
  id: ""
```

To reuse a tunnel you already made in the Console, put its ID there:

```yaml
tunnel:
  id: "tnl_..."
```

Your assumption does hold for manual provisioning, which always begins with a Console-created tunnel.